**Q: Reconciling costs, I found a Claude Managed Agents session that finished slightly above the budget we gave it. Is the cap broken?**

No, a small overshoot is expected. A session budget on Claude Managed Agents is a hard stop on what one session can spend, but the session pauses at the cap or a fraction past it, so the final figure can land a little over. The pause is reported as `stop_reason: budget_reached`. The cap is a dollar limit measured against the session's list cost. While you are auditing, check the units as well: the amount is written in cents, so "500" means $5. If your own ceiling is strict, set the budget somewhat below it to leave room for that fraction.